Changing how OkHttp behaves under the Anthropic Java SDK starts with a check: see whether the network options that the SDK already offers do the job, and replace the default client only afterward. The replacement involves depending on `anthropic-java-core` in place of `anthropic-java`, then taking a copy of the `OkHttpClient` class from `anthropic-java-client-okhttp` and customizing it. The customized client is finally used to construct `AnthropicClientImpl` or `AnthropicClientAsyncImpl`.